**What exactly gets logged about the documents involved when a primary owner enables HIPAA through self-serve?**

Three fields on the Compliance API activity `org_hipaa_self_serve_enabled`, which `GET /v1/compliance/activities` returns, identify them:

- `baa_content_hash` is the SHA-256 digest, in hex, of the Business Associate Agreement (BAA) that was accepted.
- `baa_version_label` is the version label of that agreement, for example "2026-05-06".
- `setup_guide_content_hash` is the SHA-256 digest, in hex, of the HIPAA setup guide that was current when the HIPAA configuration was enabled.

All three are strings. The agreement is identified by both a digest and a version label, while the setup guide is identified by its digest.